**Where to publish your own Claude plugin**

To publish a plugin you have built, submit it at claude.ai/directory/manage. A plugin is a package of skills, connectors, slash commands and sub-agents that specializes Claude for a role. Opening a pull request against Anthropic's GitHub collection is not the route its maintainers point to, since Anthropic states that pull requests there are not actively maintained. That collection, which is reserved for plugins made by Anthropic itself, is anthropics/knowledge-work-plugins.